Colleagues keep telling a corporate trainer that the pale text on his slides is hard to read, and he wants a measurable rule rather than a matter of taste. One example appears in the accessibility standards of `REFERENCE.md`, the sample brand guide for the fictional Acme Corporation in the applying-brand-guidelines custom skill of Anthropic's claude-cookbooks repository. The rule uses contrast ratio, a measure of how much text stands out from its background. Body text needs a minimum ratio of 4.5:1, and large text needs at least 3:1. The guide also fixes two pairings. Text on a white background uses Acme Navy (#003366), and text on a blue background uses white (#FFFFFF). Following the same pattern, the trainer would name one text color per background and check body text against 4.5:1 and large text against 3:1.